Testing a grant-writing assistant, an engineer notices something odd. Searching the web and fetching pages finish without any code from her, yet the step that saves a draft waits on her application every time.

The explanation is the main dividing line among Claude's tools: where the code runs. Server tools execute on Anthropic's infrastructure, and `web_search`, `web_fetch`, `code_execution` and `tool_search` belong to that group. Client tools execute in the developer's application; they include every user-defined tool, along with `bash` and `text_editor`, whose schemas Anthropic defines.

Her draft-saving function is user-defined, so the Claude API answers with `stop_reason: "tool_use"` and a `tool_use` block, and her code must save the draft and return a `tool_result`. The search and fetch results arrive directly, unless Claude calls them in the same group of parallel tool calls as one of her client tools.